**Q: I've finished the intake for a demand letter in the litigation-legal plugin. Is there something that turns it into an actual letter?**

Yes. The demand-draft skill, run as `/demand-draft`, does that job. It ships in the litigation-legal plugin of the GitHub repository anthropics/claude-for-legal. It drafts a demand letter from a completed intake, and the drafting is gated on a checklist covering privilege, FRE 408 (the federal settlement-communication rule), waiver and admission. You get a .docx draft, a post-send checklist and an offer to create a matter. The skill is meant for when you say "draft the demand" or "write the [type] letter", or when you have a finished demand intake ready to become a sendable draft. Like every output of the plugin, the letter is a draft for attorney review.